**Q: My self-paced `/loop` in Claude Code just stops sometimes. I thought it always scheduled a fallback wakeup so it would keep going?**

That was the older behavior. Claude Code 2.1.319, released November 6, 2026, changed self-paced `/loop` to end when a turn finishes without rescheduling. It no longer schedules a fallback wakeup in that case, so a turn that doesn't line up the next run ends the loop.

To keep the old behavior with the fallback wakeup, set this environment variable:

```bash
export CLAUDE_CODE_LOOP_KEEPALIVE=1
```

The change named self-paced loops specifically. If you aren't sure your installation has it, `claude --version` prints the installed version.